Seven slash-command skills plus one background watchdog agent make up what a user gets for product analytics work from this plugin in the Claude plugin marketplace. The skills are run by typing commands that begin with `/product-tracking-`, while the watchdog works in the background. The plugin that bundles them is called Product Tracking Skills.